Sofia is writing a Python Model Context Protocol (MCP) server for a newsroom. She needs a tool that shortens long articles, and she wants the connected MCP client to make the Claude call so that the server holds no API key.

MCP sampling does this: the server asks the client to generate text for it. The tool takes a `ctx: Context` parameter and awaits `ctx.session.create_message`:

```python
@mcp.tool()
async def summarize(text_to_summarize: str, ctx: Context):
    prompt = f"""
    Please summarize the following text:
    {text_to_summarize}
    """

    result = await ctx.session.create_message(
        messages=[
            SamplingMessage(
                role="user",
                content=TextContent(type="text", text=prompt)
            )
        ],
        max_tokens=4000,
        system_prompt="You are a helpful research assistant",
    )

    if result.content.type == "text":
        return result.content.text
    else:
        raise ValueError("Sampling failed")
```

The prompt travels as a `SamplingMessage` with role `"user"` that wraps a `TextContent`. Sofia's client also needs a sampling callback to handle the request.